**Accepted, accepted without effect, or refused**

Requesting fast mode (`speed` set to `"fast"`) on a self-hosted Claude Managed Agents server has different outcomes by model when the provider is `anthropic` or a model gateway in the `anthropic-messages` format. A refusal, the same as the Claude API gives, comes with Claude Opus 4.8. Acceptance with only standard speed comes with Claude Opus 4.6. The models accepted by default are Claude Opus 5, Claude Opus 5.5, and Claude Fable 5.2.